**Q: The Plugin delete response has both `id` and `plugin_id`. My parser reads `id`, since I assumed that's the canonical one. Do they ever differ?**

They never differ, but `plugin_id` is the one to read. In the `DeletedPlugin` object that the Claude Plugins API returns from `DELETE /v1/organizations/plugins/{plugin_id}`, the `id` field is deprecated in favor of `plugin_id`. Both hold the ID of the deleted Plugin:

```json
{
  "id": "plugin_01JyHfbRkZvD1gW7oTqXc3Ne",
  "plugin_id": "plugin_01JyHfbRkZvD1gW7oTqXc3Ne",
  "type": "plugin_deleted"
}
```

Because `id` always equals `plugin_id`, switching your parser over changes nothing in the values you get. This endpoint, like the rest of the Plugins API, is for Claude Enterprise organizations only.